An esports site generates tournament recaps in a session with three workflow runs. An editor interrupted one, and the other two stopped when the money ran out. Now that the cap is higher, the site has to work out which recaps are moving again.

Claude Managed Agents, currently in beta, reports this on the session's event stream. A session pauses at its budget with `session.status_idle` and a `stop_reason.type` of `budget_reached`. Changing the budget to a value above the consumed list cost, or removing it, resumes the paused work automatically. At that point the session emits one `workflow_run.status_running` event for each workflow run that the budget paused.

The site should therefore expect two such events, not three. A run that an interrupt paused stays paused, so the editor's halted recap is unaffected by the budget change.